Spotify's internal app store for prototypes is a place where employees can share the prototypes they have built, according to Niklas Gustavsson, the company's Chief Architect and VP of Engineering. Employees can also look at or try out prototypes made by other people. Gustavsson described it in his Office Hours interview with Boris Cherny, creator of Claude Code, while explaining Spotify's investment in prototyping for engineers and non-engineers.